**My cleanup job strips the wait tool out of a Messages API conversation once no async calls are pending. Is that safe?**

It isn't safe while the history still holds a running result (a `tool_result` with `status: "running"`) or a late result (one that follows an earlier result of the same call). The Claude Messages API looks at what `messages` contain, so it makes no difference that every call has already ended. As long as either kind of result is present, the wait tool has to be available after the last message. If a mid-conversation tool change takes it away, the request fails with a 400 `invalid_request_error` whose message includes `must leave the wait tool available after its last message`. Have your job inspect `messages` for those results instead of counting pending calls.